**`HKLM\SOFTWARE\Policies\ClaudeCode`**

`HKLM\SOFTWARE\Policies\ClaudeCode` is a Windows registry key that Claude Code reads. Claude Desktop v7.37095.0 (2026-11-24) changed how Claude Code on Windows, outside WSL, reads it in third-party (3P) deployments. Like `managed-settings.json`, the key can replace some Desktop managed settings. Putting the line below in each one you have usually prevents that. Claude Code won't start on invalid JSON in the key.

```json
"parentSettingsBehavior": "merge"
```